The analysis tool in Claude.ai, a JavaScript-running feature that Anthropic announced on October 24, 2024 as building on Claude 3.5 Sonnet, was illustrated with examples for engineering and finance. Engineers could upload performance logs from various servers, and Claude would identify areas for better resource utilization. Finance teams could upload monthly financial data, and Claude would create a financial dashboard to convey key trends and inform decision making.